**Q: To get deeper reasoning on one hard turn, I can change either the thinking setup or the effort level. Do they treat Claude's prompt cache the same way?**

A: Not quite. The thinking configuration (its mode, and `budget_tokens` in extended mode) is rendered into the prompt, so changing it always invalidates cached message blocks. Changing `output_config.effort` can invalidate them, which is a weaker statement than "always".

For the tools and system caches, both settings are model-specific. A thinking change also invalidates them on models that render the configuration ahead of them, and an effort change does so on some models. One effort route avoids the loss: on models that support per-message effort, a change carried in a `role: "system"` message inside `messages` leaves the cached prefix intact.